**Q: Our collector's hostname resolves to a private-network address. Would that explain the `invalid_address` reason on our Claude API telemetry destination, or could flaky DNS cause it?**

The private address explains it. For a telemetry destination (beta), an address is invalid when the DNS answer says the hostname doesn't exist or has no address, or when the address the Claude API would connect to isn't publicly routable or is reserved. Loopback, link-local, private-network and cloud-metadata addresses are examples. The API doesn't connect to such an address, and it retries the delivery a bounded number of times, as it does after a timeout.

Flaky DNS is classified differently: a timeout or server failure of the DNS lookup is a temporary DNS failure. The `invalid_address` reason appears once failures outlast Anthropic's threshold and the latest failure involved an invalid address.